Anthropic's guide "The AI Investment Firm" treats middle-office operations as work that suits AI agents, and it gives three reasons: the work is high-volume, it is rule-bound, and teams already measure it. In the arrangement the guide describes, agents investigate breaks (mismatches that turn up when records are reconciled) and watch shared inboxes. The operations team directs the agents' work.